**Zoom web SDK join keeps timing out. First thing to try?**

Switch networks. The Zoom plugin for Claude's Meeting SDK web reference, "Web: Joining Meeting Timeout / Browser Restriction", makes its first debug step a retry from a different network, such as a hotspot, in order to isolate policy blocks quickly. Organization policy blocking WebSocket, media or Zoom domains is one of the common root causes it names, and changing networks tests for that. The second debug step is to disable ad blockers and privacy extensions for the site. Both come ahead of inspecting requests in DevTools, which is step three of four.